**Q: I saw You.com listed among Anthropic's customers. Isn't it just a search engine?**

It began in search, but Anthropic's customer story on You.com describes a company that has moved well beyond those origins into what it calls a "productivity engine." You.com uses large language models (LLMs), Claude among them, to help millions of knowledge workers and businesses do three kinds of things: conduct research, solve complex problems, and automate workflows with AI agents. According to the story, the platform gives users comprehensive answers and automates complex tasks, so its aim is to help people be more productive and not only to find information for them.